When adoption figures look smaller than what an administrator sees across the company, three questions help locate the cause. Does the organization reach Claude Code through Amazon Bedrock? That activity is not returned at all. Does it use customer-managed encryption keys? Some details of Claude Code and Cowork use are then omitted to protect its data. Do its Cowork sessions run in the cloud, in environments that Anthropic manages? Several connector counts can leave that use out. These three cases are known limitations of the Claude Enterprise Analytics API, the organization-wide analytics API for Claude Enterprise.